**Q: Why does the review-reputation skill in Anthropic's Small Business plugin care so much about approval before a reply is posted? Couldn't a bad one be fixed later?**

The skill's gotchas file, which lists common mistakes, treats an unapproved post as something that cannot be undone. It describes a review response as permanent, public and attributed to the business owner by name. Every future customer who finds the review also reads the response beneath it. In the file's words, there is no version of "we'll fix it next run" that reverses the posting, which is why the skill has Claude get the owner's yes first.